Claude in Excel, part of the Claude add-in for Microsoft 365, works on the open workbook. It analyzes data, writes formulas, and debugs #REF! errors and circular references. It can also run scenario tests without breaking the model, build a sheet from a template, and cite back to specific cells.